A night-shift developer checks her plan usage, sees the message below, and nearly stops working because she thinks she has been cut off from Claude:

```text
rate limited until 3:14am
```

In Claude Code `/usage`, a message like this concerns only the lookup of plan limits. Claude Code cannot fetch those limits again until the time shown, but her work with Claude is not limited by it, so she can carry on with her task.

The `r` key retries the request, but pressing it before 3:14am brings back the same message. Once that time has passed, pressing `r` in `/usage` returns fresh data.